A product manager for a Zoom whiteboarding add-on wants the app to check what a user is entitled to before showing certain features. The developer on the project has to name the permission and the calls involved.

Zoom's classic OAuth scopes include two for this purpose. A scope is a permission that an app requests, tied to specific APIs. The classic scopes reference in the Zoom plugin for Claude (anthropics/knowledge-work-plugins) lists `marketplace_entitlement:read` and `marketplace_entitlement:read:admin`, both described as "View entitlements". Each covers the same two APIs:

- Get app user entitlements
- Get a user's entitlements

The developer writes these two calls into the plan and requests one of the two scopes. Since the API lists are identical, choosing the admin form does not add a third call.